No git command runs for Claude Code's changes pane at the start of a session. The repository lookup waits until something needs it: either the person runs `/diff`, or the first edit that may open the pane arrives. A single `git rev-parse` then runs at the root that `vcs.detect` reported when the session began. Even a result of no repository is remembered, and `/clear` or `/resume` forgets it. This timing belongs to the diff mod, the built-in plugin behind `/diff`.